**Q: We usually generate a key for each service account as a backup. The one Claude Tag acts as is inside a VPC Service Controls perimeter, so a key should be safe, right?**

It isn't, so don't create keys for that service account. A Claude Tag Google Cloud identity connection that acts as a service account can need two ingress rules for that account: one for acting as it (`iamcredentials.googleapis.com`) and one for calling the Google API. Both admit the identity from any network, which means the perimeter won't block a person holding stolen credentials. The connection doesn't rely on a key anyway: Claude exchanges a short-lived identity token at your workload identity pool, and no service account key is stored in Claude.